**When only `global` or `us` will do**

Putting `eu.`, `jp.` or `au.` in front of certain Claude base model IDs doesn't give a supported inference profile on Amazon Bedrock, since those models route only through the `global` and `us` prefixes. AWS can add prefixes later, and its model cards list the IDs. The five models with exactly this pair are Claude Fable 5 (`anthropic.claude-fable-5`), Claude Fable 5.1 (`anthropic.claude-fable-5-1`), the limited-availability Claude Mythos 5.1 (`anthropic.claude-mythos-5-1`), Claude Sonnet 5.6 (`anthropic.claude-sonnet-5-6`) and Claude Opus 5.6 (`anthropic.claude-opus-5-6`).